**The warm-up never gets answered, so why would I send it a thinking setting?**

*Beginner question, sorry! My app uses adaptive thinking and I left that line out of the cache-priming call.*

Put it back. A pre-warm on the Claude API is a `max_tokens: 0` request that runs prefill (reading the prompt) and writes the prompt cache. Nothing is generated, but `thinking` and `effort` are still rendered into the prompt, so they affect which entry gets written. For adaptive-thinking traffic, repeat both values exactly as your real requests send them; otherwise the entry may never be hit. The values in this Python SDK call are examples, so substitute your own:

```python
client.messages.create(
    model="claude-opus-5-6",
    max_tokens=0,
    thinking={"type": "adaptive"},
    output_config={"effort": "high"},
    system=[{
        "type": "text",
        "text": SYSTEM_PROMPT,
        "cache_control": {"type": "ephemeral"},
    }],
    messages=[{"role": "user", "content": "warmup"}],
)
```